Support for API version 2026-10-21 reached C# developers using Anthropic's Foundry client on the same date, 2026-10-21, and it came labeled as a breaking change. The release that carried it was `Anthropic.Foundry` 1.0.0, the Foundry package in the Anthropic C# SDK. Its predecessor, 0.8.0 from 2026-10-14, came out a week before this API version was added.